**How the LLM judge graded in the Claude Cookbook RAG guide**

The LLM judge in the Claude Cookbook guide "Retrieval augmented generation" (July 2, 2024) is a model that compares a generated answer with a reference answer. In the recorded run, that judge was Claude 3.5 Sonnet, and it graded on substance. Different wording, different formatting and extra detail did not cost an answer its correct mark, provided that nothing contradicted the reference. Missing critical elements of the reference led to an incorrect mark.